Qualified human review must come before anything enters a regulated record. That is the condition Anthropic attaches to the document and regulatory work that begins once research results leave the lab. The Claude Science product guide assigns this later work to the Claude surfaces that surround Claude Science, and it identifies them as Cowork and Microsoft 365.